**We pass Claude twelve tools per request. How many cache markers does that take, and how will the token counts change?**

One marker is enough. Prompt caching lets the Claude Messages API reuse an already processed prefix of your request. Put `"cache_control": {"type": "ephemeral"}` on the twelfth and final entry of your `tools` array. That tool and the eleven defined ahead of it are cached together as a single prefix.

The response's `usage` object shows the effect. On the first call, the tokens of the tool definitions are reported in `cache_creation_input_tokens`, which counts cache writes. On later calls within the cache lifetime (5 minutes by default), the same tokens are reported in `cache_read_input_tokens`, which counts cache reads.